Bike-share rebalancing plans come from scripts that Claude launches through the Claude API's bash tool (`bash_20250124`). The Python backend has a `session` object wrapping one long-lived bash process: `execute_command` runs a command, `restart` replaces the shell, and `process` was created by `subprocess.Popen` with `start_new_session=True`, giving it its own process group. A hung script blocks `execute_command` indefinitely.

Running the call in a single worker thread lets the backend wait with a limit:

```python
import concurrent.futures
import os
import signal


def execute_with_timeout(session, command, timeout=30):
    with concurrent.futures.ThreadPoolExecutor(max_workers=1) as pool:
        future = pool.submit(session.execute_command, command)
        try:
            return future.result(timeout=timeout)
        except concurrent.futures.TimeoutError:
            os.killpg(session.process.pid, signal.SIGKILL)
            session.restart()
            return f"Error: command did not finish within {timeout} seconds"
```

The default is 30 seconds. `os.killpg` kills the whole group, meaning the shell plus every process the command started. The backend sends the returned message to Claude as a `tool_result` with `is_error` set to `true`.